# Memo to claude.ai administrators: what your plugin edits do

To administrators who edit organization-owned plugins in our Claude Enterprise organization, which a release pipeline also manages through the Plugins API.

**Choosing a version has a lasting effect.** When you choose a version in claude.ai, the plugin becomes pinned to it (`served_version_pinned: true`). A publish into the plugin by you or by a member does the same once it goes through, as does the pipeline's `POST /v1/organizations/plugins/{plugin_id}` request. Unpinning is not possible. Any of those actions can pin the plugin again, to that version or a different one.

**Saving a version on a pinned plugin has three cases.**

- The pin was last set through the API: your version is stored, and someone has to choose it before members get it.
- The pin was last set in claude.ai, and the newest version before your save was the served one or a waiting one (stored pending its content scan): your version might go live without being chosen. The plugin still reports `served_version_pinned` as `true`.
- The pin was last set in claude.ai, and the newest version was something else, for instance an API upload not yet served: your version is stored until chosen.

API pins dating from before November 8, 2026, should be treated as claude.ai pins in this list, until they are replaced by setting the served version through the API.

**A waiting version can be overtaken.** If an API upload becomes the served version, the wait is canceled, and your version goes out only if someone chooses it. To learn how its scan went, ask for the version itself to be read, because the plugin object's `content_scan` describes only the served version.